**Fixing caching before searching over models and effort**

Out of the box, the public tau2-bench harness resends the entire dialogue on each turn with no caching. Anthropic changed that ahead of its two `hillclimb` searches on the retail tasks, so each search measured effort and prompt changes (and, in the first, a model switch) with cache breakpoints already in place. The breakpoint layout did not come from `hillclimb`. It was the output of an earlier run of a different Claude API skill command, `cost-optimize`.